A sponsor's project lead is asked to describe how sites will be checked, and her draft says only "regularly," which is too vague to use. Section 10.1.7 of the NIH/FDA clinical trial protocol template, included in the clinical-trial-protocol skill in Anthropic's healthcare repository, breaks clinical monitoring into three dimensions she can state one by one. Type is the form monitoring takes, for example on-site or centralized. Frequency is its timing, for example early, for initial assessment and training, versus throughout the study. Extent is its depth, for example comprehensive review with 100% data verification versus targeted or random review of certain data with less than 100% verification. The template's example text adds that targeted verification may cover endpoint, safety and other key data variables.